**Network events from a self-hosted Agent Proxy**

Network events are records that Anthropic can keep for requests passing through a self-hosted Agent Proxy, on a best-effort basis. They apply to sessions in Claude Tag, and to the sessions and Claude Tag routines that those sessions start. For GitHub traffic that the proxy relays to Anthropic, which happens in sessions using Anthropic-managed git, an event includes up to the first 4 KB of the request body and up to the first 4 KB of the response body.